Idira's Secure Workload Access, abbreviated SWA, is how the company formerly called CyberArk implements SPIFFE in its Secrets Manager. SWA issues a workload a JWT-SVID, a short-lived JSON Web Token that carries the workload's SPIFFE ID. The workload presents that JWT-SVID through Workload Identity Federation (WIF), receives an Anthropic access token in exchange, and calls the Claude API with the access token.